**Q: Why does every Claude call in the Anthropic Go SDK start with `context.TODO()`? And where's the config struct for the client?**

Both come from the SDK's design, which uses context-based cancellation and functional options. Request methods such as `client.Messages.New` take a `context.Context` as their first argument, and that context is how a request gets cancelled. Short examples pass `context.TODO()`, but you can pass your own context instead.

Client settings are functional options: function calls passed as arguments to `anthropic.NewClient`. They live in the package `github.com/anthropics/anthropic-sdk-go/v2/option`.

```go
client := anthropic.NewClient(
	option.WithAPIKey("my-anthropic-api-key"),
)

message, err := client.Messages.New(ctx, anthropic.MessageNewParams{
	Model:     anthropic.ModelClaudeOpus5_6,
	MaxTokens: 1024,
	Messages:  messages,
})
```

In this snippet, `ctx` is your context and `messages` is your `[]anthropic.MessageParam`.